Taped to a mobile developer's monitor is a note listing how hard each model should work: one level for routine edits on one model, another for tricky debugging on a second. She resets the level by hand whenever she switches in Claude Code.

Claude Code can remember this through the `modelSettings` key, which saves an effort level for each model. It writes `low`, `medium`, `high` or `xhigh` under the model currently in use when she does either of these:

- saves the level as her default with `/effort` or the `/model` picker's effort slider, in an interactive session on her machine
- picks the level in the VS Code extension's model picker

She selects a model, saves its level, and repeats for the next model. In some other kinds of session, `/effort` applies to that session only.